**Listing memory stores in the Claude API**

The Claude API returns memory stores through the List Memory Stores endpoint, `GET /v1/memory_stores`. The endpoint is in beta, and the documented requests opt in with the header `anthropic-beta: agent-memory-2026-07-22`. Three headers are accepted, each marked optional: `anthropic-version` (a string), `anthropic-beta` (an array of beta names) and `anthropic-workspace-id` (a string).

A successful response carries the stores in a `data` array. Every element is a `BetaManagedAgentsMemoryStore` object, and the order runs from the most recently created store to the oldest. When nothing matches the filters, `data` is empty.

The example response contains one store:

```json
{
  "id": "memstore_01Wf3kQ8tZxB2mVr7HcJ4aNd",
  "archived_at": null,
  "created_at": "2026-03-15T10:00:00Z",
  "description": "Per-user preferences and project context.",
  "metadata": {},
  "name": "User Preferences",
  "type": "memory_store",
  "updated_at": "2026-03-15T10:00:00Z"
}
```

Eight fields appear in it. The `id` identifies the store, and `type` holds the value `"memory_store"`. Alongside those are `name`, `description` and `metadata`, plus the time fields `created_at`, `updated_at` and `archived_at`, the last of which is `null` in this example.

Archived stores are absent from a plain request, because the optional boolean query parameter `include_archived` defaults to `false`. A caller who wants them in the list sends `include_archived=true`.